A Compliance Access Key that can already delete chats, files, projects, and code artifacts can also delete Claude Tag sessions, the stored records of Claude's work in Slack. One scope grants all of these deletions: `delete:compliance_user_data`. Without it, a key can't call the Compliance API's beta endpoint for deleting sessions, which Enterprise plan organizations with the API enabled can use. The scope is chosen at key creation by an organization owner or a primary owner.